`claude -p '/code-review ultra'` doesn't return ultrareview findings, which makes it the wrong choice for scripts. Where ultrareview (Claude Code's research preview cloud code review) is available, the `-p` run launches the cloud review and exits without waiting for it. It can also stop without launching anything when the review would bill usage credits. Scripts should call the dedicated subcommand instead:

```bash
claude ultrareview
```